A veterinary clinic network's lookup tool throws "channel not found" for a staff scheduling channel, and the developer has been showing "unknown" as Claude's configuration there. A better answer is available.

The Claude Tag API, a beta limited to Claude Enterprise organizations, lists only Slack channels that are set up. A channel that isn't set up stores no settings of its own, so it follows its workspace. The workspace's values therefore describe it.

The fix has three steps. Look up the channel's `slch_` ID by its Slack ID. In a Slack Enterprise Grid, try the Grid's ID as well. If nothing is found, read the workspace with `include_inherited` set to `true` and report those settings for the channel. One exception applies: in a channel shared across Grid workspaces, Claude might use only the Slack defaults (organization-wide values set in claude.ai), whatever the API returns.